**Briefing: typography rules in the frontend-design skill**

*Context.* The frontend-design skill lives in the GitHub repository anthropics/claude-plugins-official, at `plugins/frontend-design/skills/frontend-design/SKILL.md`. It guides Claude toward distinctive, intentional visual design for new UI and for reshaping existing UI. Typography is one of the areas it helps with, alongside aesthetic direction and avoiding choices that read as templated defaults.

*Premise.* In the skill's words, "Typography carries the personality of the page."

*Families.* Display or headline text and body text do not need different typefaces. One family is acceptable and so are two, but two must be clearly distinct. The typefaces should be picked deliberately, not taken from the default families that would be reached for on any other project.

*Scale.* A clear type scale is expected, following the default guidance of The Elements of Typographic Style, with weights, widths and spacing set on purpose. Where type appears as a headline or visual element, its treatment should be an active part of the design, not a neutral delivery vehicle for content.

*Lines.* The default line length is less than 80 characters. Serif typefaces are allowed slightly longer lines, and serif body text should have slightly more line-height than a sans-serif would get.

*Treatments to avoid.* Three defaults are singled out as the commonest tells of a generated page. The first is accenting a single word or phrase in a headline, for instance by setting one word in italic, bold or a different color. The second is setting labels in all caps. The third is placing unnecessary typographic labels above content.